`metadata.uid` receives the activity's `id`, unchanged, when an Anthropic Compliance API Security posture activity is mapped to Open Cybersecurity Schema Framework (OCSF) 1.6.0.

```json
{
  "metadata": {
    "uid": "activity_01Kp5RvNd8Wc3TgMy6BxQf4Z"
  }
}
```

The attribute means something else in OCSF 1.7.0. There, `metadata.uid` is the identifier of the OCSF event itself, while `metadata.original_event_uid` is the attribute that holds the identifier from the originating system, which here is the activity's `id`.